The Common Room plugin's Contact Signals guide gives four qualities of a strong conversation starter: it references something specific, shows homework, opens a door without forcing one, and connects to value. One of its two templates builds on the contact's community question: "I saw your question in the community about [topic] — we just released a feature that addresses exactly that. Would it be useful to walk through it?" The other mentions a jump in the team's usage of a feature. The partner-built plugin is in Anthropic's knowledge-work-plugins repository.